**ap-processor keeps disputed balances in aging**

For short pays (partial payments of a bill) and disputes, the ap-processor skill in Anthropic's Small Business plugin tells Claude to keep the disputed balance visible in aging, the view of unpaid amounts by how long they have been outstanding. The skill's Payment Run reference gives the purpose directly: the balance stays in view "so it does not quietly age into a collections call."